Whatever spelling a PHP developer used when creating the runner is the spelling that works later in the loop. The Claude API's tool runner (beta) is created with named arguments like `maxTokens: 1024` in `toolRunner()`, and its parameter arrays use the same camelCase keys. The current limit is `$runner->getParams()['maxTokens']`, and a higher one stored in `$doubled` is set with `$runner->setMessagesParams(['maxTokens' => $doubled])`. To learn whether a response in `foreach ($runner as $message)` was truncated, import `Anthropic\Beta\Messages\BetaStopReason` and compare `$message->stopReason` with `BetaStopReason::MAX_TOKENS->value`.